**Tiniest Cloud: a Claude marketplace plugin for putting apps online**

Tiniest Cloud is one of the plugins listed in the Claude marketplace on claude.com. Its listing describes it as a way to build apps, websites, dashboards and reports and put them online directly from Claude. The listing says that the number of these is unlimited, that they go online "free and secure", and that the work happens through the Tiniest Cloud connector.

According to the listing, everything put online this way arrives with a set of built-in services:

- sign-in
- a database
- realtime
- push notifications
- scheduled jobs
- AI

The listing adds that there is "no server to set up." These six services are claimed for each app, website, dashboard or report, so a dashboard published through the plugin is described as having the same built-in features as an app.

Three components make up the plugin. The first is the connector, which carries the plugin's own name, Tiniest Cloud, and connects to app.tiniest.cloud. The other two are called tiny and tiny-design. All three appear under the heading "What's included" on the listing page, which also has an "Add to Claude" link that opens in a new tab.